After a container restart, Luis checked his report-writing agent and found a puzzling half-recovery. The conversation history came back, but the draft spreadsheets the agent had produced were missing, and so was the project's `CLAUDE.md` memory file.

His deployment uses the Claude Agent SDK with a `SessionStore`, the adapter that copies session data to durable storage. What it copies is the transcript and nothing else. `CLAUDE.md` memory files fall outside its scope, and so do other artifacts in the session's working directory, such as those drafts. By default these files sit on the container's filesystem, which does not survive a restart, a scale-down or a move to another node.

Luis has two ways to keep them: mount a shared volume that holds those files, or sync them separately to storage of his own. The `SessionStore` continues handling transcripts alongside whichever option he picks.